Buried in a greenhouse-monitoring startup's sensor-cleaning script is the line `THRESHOLD = 47`, and nobody recalls why. The script has no usage notes, and on a malformed row it simply crashes, leaving Claude to work out what happened.

The script is bundled in an Agent Skill, a folder with a `SKILL.md` instruction file and utility scripts that Claude can run through bash. Before such a Skill is shared, its scripts should pass four checks:

1. They solve problems rather than defer to Claude.
2. Their error handling is explicit and helpful.
3. They have clear documentation.
4. They contain no "voodoo constants": every value is justified.

The developer therefore handles malformed rows inside the script, prints a message naming the row and the expected columns, documents how to run it, and either explains 47 in a comment or replaces it with a value the team can defend.